The 3-statement-model skill in Anthropic's financial-services GitHub repository audits a net operating loss (NOL) schedule against several rules. Beginning NOL is zero in Year 1 for a newly formed business, and NOL is generated only when earnings before tax (EBT) are below zero. The schedule's deferred tax asset ties to the balance sheet. NOL utilization is at most 80% of EBT, which the skill describes as the post-2017 federal limitation. The NOL balance cannot go negative, and tax expense is zero when taxable income is zero or less.